A teacher of English learners wants to know what help her students will have when they face a blank line after reading a historical letter. She has also seen word lists that printed as rows of stray vertical bars.

The social studies worksheet template in Anthropic's `k12-lesson-differentiation` skill prints two sentence supports under the line "You can use these sentence supports:"

- "This source shows ___ because ___. This matters because ___."
- "My strategy was ______ because ______."

Above them is the Vocabulary section, which comes from `from_shared: vocabulary`, a reference to content that all three tier worksheets share. The renderer formats the term–meaning pairs itself. For that reason the skill tells Claude never to type a pipe-character table into a `text` field. Groups A, B and C all receive the glossary and the sentence supports.